# Two kinds of chat file in the Compliance API, compared

Anthropic's Compliance API has separate paths for two kinds of file in Claude chats. The first kind is a file referenced in chat messages. The second is a Claude-generated file, meaning one that the assistant created via tool use.

| | File referenced in chat messages | Claude-generated file |
|---|---|---|
| Path segment | `files` | `generated-files` |
| ID parameter | `claude_file_id` | `claude_gen_file_id` |
| Metadata endpoint | Get file metadata | Get Claude-generated file metadata |
| Download endpoint | Download file content | Download a Claude-generated file |

Reading works the same way for both. A GET request on the file's path returns metadata, and a GET request on that path plus `/content` downloads the binary content.

```
GET /v1/compliance/apps/chats/files/{claude_file_id}
GET /v1/compliance/apps/chats/files/{claude_file_id}/content

GET /v1/compliance/apps/chats/generated-files/{claude_gen_file_id}
GET /v1/compliance/apps/chats/generated-files/{claude_gen_file_id}/content
```

The first line retrieves a referenced file's metadata with no download of its content, and the second line, its sibling, supplies the bytes. The third and fourth lines do the corresponding jobs for a file that the assistant produced through a tool.

The `files` path also accepts a DELETE request, which is the Delete file endpoint:

```
DELETE /v1/compliance/apps/chats/files/{claude_file_id}
```

Only the HTTP method separates this call from Get file metadata, but its effect is to delete that specific file permanently. The operation is destructive, and there is no way to undo it.